**Q: My MCP client saw an `inputRequests` key during the synchronous question round, and the same key showed up later inside the task. Should I skip it as a duplicate?**

Don't skip it on that basis. In SEP-2663, the MCP Tasks Extension proposal created 2026-04-27, the keys of a task's `inputRequests` are unique only within that task's lifetime. The uniqueness scope does not reach back to keys from a preceding multi round-trip request (MRTR) phase, the synchronous `InputRequiredResult` exchanges that can come before `CreateTaskResult`.

The two flows share field names but hold separate state, and the MRTR keys were consumed when that phase ended. Your client does not need to deduplicate keys across the flows. SEP-2663 is Final and preserved as a historical record, while the current MCP specification carries the authoritative requirements.